Bucket settings in the setup file for Enterprise Frontier Safeguards (EFS, in beta) customer-owned storage on Amazon S3 go beyond default KMS encryption. Versioning is enabled, public access is blocked, ACLs are turned off through `BucketOwnerEnforced`, and S3 Object Lock stays off. The file is the CloudFormation or Terraform file that the Claude Console provides. Keep this bucket separate from Enterprise Frontier Safeguards on Amazon Bedrock, which shouldn't use the same bucket.